A language learning app has a working Terraform configuration for the Claude API, with `organization_id` and `profile` in its provider block. The team is starting a second deployment of its conversation agents on Amazon Bedrock and plans to copy the block and add one line.

Copying won't carry over cleanly. On Claude Managed Agents on Amazon Bedrock (`platform = "bedrock"`), five arguments of the Anthropic Terraform provider aren't available:

* `organization_id`
* `profile`
* `api_key`
* `auth_token`
* `base_url`

The team leaves those out and writes the block with the platform's own arguments:

```hcl
provider "anthropic" {
  platform       = "bedrock"
  aws_region     = "us-east-1"
  aws_account_id = "123456789012"
}
```

Requests are signed with AWS credentials from the default AWS credential provider chain. To select a named AWS profile, the argument is `aws_profile`, which is distinct from the unavailable `profile`.